The `Image` element of a Claude Code mod, which draws a PNG or raw pixels, can appear as a picture inside tmux when the versions and layout are right. It needs Claude Code v2.1.310 or later and tmux 3.3 or later. Claude Code must run in a tmux pane, not a tmux popup, and tmux must run inside kitty 0.28 or later, Ghostty, or iTerm2 3.5 or later. Further requirements cover tmux options, iTerm2 settings, and passing the picture as `png` or `rgba` bytes. Missing any one shows the `alt` text.